Every request from a board-game rules assistant repeats the same long rulebook, tool definitions and chat history, and tricky rulings need careful reasoning. The developer tuned all of this on the first-party Claude API. Now the app is moving to Claude Platform on AWS, which Anthropic operates, and he expects to learn new parameter names.

His settings carry over. Adaptive thinking and the effort parameter work with the same parameters as on the Claude API. Extended thinking does too, but only on the models that support it.

For the repeated content, prompt caching reduces latency and cost by caching tools, system prompts and message history. All prompt caching capabilities are available on Claude Platform on AWS: the 5-minute TTL (time to live, the cache lifetime), the 1-hour TTL and automatic caching. The rulebook in the system prompt, the tool definitions and the running chat are all cacheable.